**`error.details.error_code` on Create Invite**

`error.details.error_code` is the place in the response body where the Claude API's Create Invite endpoint (`POST /v1/organizations/invites`) reports its specific errors, such as `already_member` or `invite_already_exists`. Nearly all of these endpoint-specific codes come with HTTP status 400. The exception is `sandbox_egress_restricted`, which comes with HTTP status 403. Like any method in the API, Create Invite can also return the general HTTP errors.